To score the final answers of a retrieval augmented generation (RAG) system, a second model can check each answer against a reference and report both a reason and a verdict. Anthropic's Claude Cookbook RAG guide of July 2, 2024 did this in its recorded end-to-end evaluation, with Claude 3.5 Sonnet grading answers written by Claude 3 Haiku against a "Correct Answer". The verdict, `true` or `false`, appeared in `<is_correct>`, the reasoning in `<explanation>`, and the outer tag around the pair was `<content>`.

```xml
<content>
<explanation>The Generated Answer is incorrect. ...</explanation>
<is_correct>false</is_correct>
</content>
```